After several browsing tasks, a user may want to check which websites they have given Claude permission to act on. In the built-in browser, which opens beside the conversation in Claude Desktop, the review takes two steps: open the browser panel's **⋮** menu, then select **Manage allowed sites**.